The `zoom-meeting-sdk-android` skill in the partner-built Zoom plugin for Claude recommends an order for interface work in Android apps that use the Zoom Meeting SDK. It says to begin with the default UI and use it to validate the first successful join or start of a meeting. Custom UI comes afterward, and the skill sets a condition for that move: authentication, meeting state transitions and permissions should all be stable. The advice appears under Routing Notes in the skill's `SKILL.md` in `anthropics/knowledge-work-plugins`.